**Targets: a Bundle's attachments**

"Targets" is the Claude Tag API's word for a Bundle's attachments to Slack channels and workspaces, a Bundle being a named set of access such as connectors and repositories. Targets are listed per Bundle. The reverse query is missing: no endpoint lists the Bundles of one channel or workspace, so an audit gets that answer by going through each Bundle's targets. The API is in beta and restricted to Claude Enterprise organizations.